**Programmatic calls to `web_search` and `web_fetch`**

`web_search` and `web_fetch` are server tools in the Messages API. The Claude Cookbook's Python agentic search loop calls them programmatically, meaning from code that Claude writes and runs in code execution. The purpose is context control: a run with 50+ page fetches does not flood the context window. The harness needs an API key with access to the `web_search`, `web_fetch` and `code_execution` server tools. In the demo transcript with `claude-sonnet-5-5`, the visible tool calls are `code_execution` calls.